**Does my runner need different output code for the baseline and for later rounds?**

*Hoping to write one save function for our Claude eval hill-climbing setup.*

One function covers it. Each variant directory in the default layout under `.claude/hillclimb/<flow>/` gets the same three run outputs, whether it is `baseline/` (the app before any change) or `v1/`, `v2/` and onward (one per round):

- `results.jsonl` holds one JSON object per (case, rep) pair, where a rep is one repetition of a case.
- `summary.json` is the header for that variant.
- `traces/` is the folder of full transcripts.

With 30 cases at 2 reps, every variant's `results.jsonl` has 60 lines. Use these exact names, because the report generator reads the tree directly.